**Questions and answers about the Nevis connector for Claude**

*What is Nevis, and how does it relate to Claude?*
Nevis calls itself "the AI platform for wealth management." It appears in the Claude marketplace with an MCP connector, a collection of named tools that lets users work with Nevis from Claude.

*How many tools does the connector list?*
It lists 21. All of them carry the `nevis_` prefix, and between them they deal with clients, notes, tasks, comments and users.

*Which tools concern clients?*
Five do: `nevis_create_client`, `nevis_get_client`, `nevis_update_client`, `nevis_list_clients` and `nevis_list_client_summaries`.

*Is there a tool for deleting a client?*
No such tool is listed. The client tools cover creating, getting, updating and two kinds of listing.

*Which tools handle comments?*
Four tools do, and two of them create comments. A comment on a note uses `nevis_create_note_comment`, and a comment on a task uses `nevis_create_task_comment`. The remaining pair, `nevis_update_comment` and `nevis_delete_comment`, edit and remove comments. No listed tool is named for commenting on a client.

*What does the connector offer for users?*
The user tools are `nevis_get_current_user` and `nevis_list_users`. With two entries, this is the smallest of the five groups in the Nevis tool list.